A budget sheet for cutting the Claude cost of a dependency-upgrade agent lists two separate batches: one to learn how much scores wobble between identical runs, and another to learn where the agent's tokens go before trying other models and effort levels.

One batch covers both. Repeat runs of the unchanged config establish the noise bar, the size a difference must reach to be believed. The same baseline repeats feed the round-0 diagnostic of the model×effort walk, which is Step 2 of the cost-reduction search.

While measuring the bar, the engineer keeps the transcripts and reads two quantities out of them: output-token share and turns per task. The second batch comes off the budget sheet, and the harness is set to save the transcripts of every baseline repeat.